**Can I run cleanup when I hit Esc mid-response in Claude Code? Stop doesn't seem to trigger.**

Use the `Interrupt` hook event. `Stop` doesn't run after an interrupt, whereas `Interrupt` fires when an interrupt, such as pressing `Esc`, ends Claude's turn in the main conversation. It is meant for logging a turn that was cut short or tidying up after it.

Two things to check. First, the event needs Claude Code v2.1.335 or later. Second, Claude Code ignores the hook's output and exit code, with `terminalSequence` as the only exception, so treat the hook as a place for side effects such as writing a log line, not as a way to return a decision.